`settings-bash-sandbox.json` is an example Claude Code settings file in the `examples/settings` folder of the anthropics/claude-code repository. It requires the Bash tool to run inside a sandbox, and it blocks user- and project-defined permission `allow` / `ask` / `deny` rules. Unlike `settings-lax.json` and `settings-strict.json`, it does not disable `--dangerously-skip-permissions` or block plugin marketplaces. The folder's README describes these examples as community-maintained snippets that may be unsupported or incorrect.